**Q: I'm new to Claude Tag's Federated agent access. What does setup involve, and who has to do what?**

The work splits in two. In the console, an organization Owner or an admin with full Claude Tag management permission connects a gateway, AWS role, Google Cloud identity, or authorization server under **Federated agent access**. They add that connection to a bundle, the grouping that determines where a connection applies, and apply it to the Slack channels where Claude should use it.

On your side, the cloud or gateway administrator configures the system to trust Anthropic's issuer for the signed identity tokens that Claude presents. They also set it to check that each token's subject, the value naming the organization and agent, belongs to your organization. That system then decides what the agent may do.